Permanent archiving for agents and deletion for memory stores and memories are the outcomes of tearing down Claude Managed Agents on Amazon Bedrock resources with the Anthropic Terraform provider. The command that produces them is `terraform destroy`. A safeguard can block the teardown for two of the beta resources, `anthropic_beta_bedrock_agent` and `anthropic_beta_bedrock_memory_store`. That safeguard is deletion protection, the `deletion_protection` setting that makes the provider refuse to destroy or replace a resource while it is on.